`BetaManagedAgentsMemory` is the object returned by the beta Update a Memory endpoint in the Claude API on Amazon Bedrock. It represents a text document at a path inside a memory store. Its `content` field is `null` whenever the response uses `view=basic`. Because `basic` is the default for update operations, an update sent without the `view` query parameter returns the memory with `content` set to `null`.